**We've never used august and have no account set up there. How do we get from nothing to having digital twins we can talk to in Claude?**

According to the august listing in the Claude plugin marketplace, you can start inside Claude. A user with no august workspace asks Claude to "set me up on august", and Claude creates a workspace on the spot. The user supplies two things: a name for the workspace and a choice of vertical. Creating the workspace is only the first step. Next, you connect your data so that august can build the twins from your user data. Those twins are the stand-ins for your users that the connector then lets you interview or survey.